**My Claude Code teammate came back after I had Claude message it, but it doesn't act like the custom agent I set up. What happened?**

Check the sending agent's tool result for a notice that begins `Its agent definition was not restored`. In a Claude Code agent team, when Claude messages a teammate that has stopped, Claude Code brings that teammate back. It can do so without re-applying the subagent definition the teammate was originally spawned from.

The notice comes right after the resume report in the tool result of the agent that sent the message, and it names the reason the definition was skipped. One such reason is that the definition file came from a folder with no saved trust. Read the stated reason first, since it tells you what to fix.